Suppose the credential that a tunnel client uses to connect a Claude Enterprise MCP tunnel has been exposed. In that situation, skip the ordinary steps for swapping in a new connect token and follow the leaked credential response instead. Whether the tunnel is a research preview tunnel makes no difference: an exposed connect token is handled as a leaked credential either way.